Before adding mid-chat instructions to a bike-rental concierge on Claude Fable 5.2, a developer wants to know whether the team has to opt into a beta. The first need is simple: telling the model that a pickup location has moved, without rewriting the system prompt.

A plain mid-conversation `role: "system"` message needs no beta on Claude Fable 5.2 through the Claude API:

```json
{"role": "system", "content": "Pickup location is now Harbor Street (was Station Square)."}
```

Two extras do require one. The `clear_at` field, which scopes a system message to a single turn, uses beta `mid-conversation-system-clear-at-2026-08-21`. The tool-change blocks `tool_addition` and `tool_removal`, which announce a new or withdrawn tool, use beta `mid-conversation-tool-changes-2026-07-01`. Placement still matters for the plain form: it must follow a user message, or an assistant message that ends in a server-tool result, and anywhere else it is a 400.